**A 500-character limit on plain-language tool searches**

Five hundred characters is the longest natural language query Claude can send when searching for tools through the Claude API. A developer who prefers that Claude describe the tool it wants in ordinary words, rather than build a regular expression, chooses the BM25 variant of the tool search tool. Its type is `tool_search_tool_bm25_20251119`, it works on Claude 4.5 and later models, and the search text appears in the `query` field of the call's `input`. In Python SDK code the declaration is:

```python
{"type": "tool_search_tool_bm25_20251119", "name": "tool_search_tool_bm25"}
```